To learn how many members and chats use the model router in unified Claude, and how usage and spend have changed, an Enterprise plan organization running the beta opens Analytics and picks the sidebar item called "Auto model." Figures for usage and cost may not be there right away, because they can need a couple of days to appear once Auto is enabled. Some organizations don't have this Analytics view at all.